Could Anthropic's side overwrite an answer that the team has already filed? An operations lead at a tool-rental chain asks this about its Claude reservations assistant, which uses Enterprise Frontier Safeguards (EFS, in beta) with customer-owned storage in an Amazon S3 bucket.

The IAM role ending in `review` can't write, change or delete a response. Its reach covers four prefixes:

- `review-cases/`: it writes, reads and lists Safety Cases.
- `review-summaries/`: it writes summaries.
- `review-notices/`: it writes Safety Notices.
- `review-responses/`: it reads and lists the responses from the customer's team.

Permanent deletion by this role applies to cases, summaries and Safety Notices. A Safety Case may be removed through it, while the chain's own replies under `review-responses/` are open to the role for reading and listing only.